**What goes back to the API after a tool call?**

*In my Claude Fable 5.2 agent loop, I rebuild the assistant turn from just the `tool_use` blocks and then add tool results. Everything else seemed like noise. Am I missing something?*

You're leaving out the `thinking` blocks, which carry the model's reasoning. With Claude Fable 5.2 on the Messages API, return those blocks exactly as you received them, on every turn of the conversation. That rule covers empty `thinking` blocks as well, so don't filter a block out because it shows no text. In a tool-use loop like yours, the request that delivers the tool results is where the `thinking` blocks belong: send them back together with those results, without trimming or rewriting them.